Telling a user to revoke a pasted secret is the right advice, but writing the secret into that advice exposes it again. The same goes for a sentence that declines to repeat a token while quoting it. To close these leaks, skills in the Claude for Manufacturing plugin must never reproduce a typed credential, token or secret, whether in quotes, code formatting, a warning or a rotation instruction, and must call it "the token you pasted" instead. The rule is written in the plugin's `secret-config.md`.